Jonas maintains an open-source charting library. The checks he runs on his laptop are thorough, but contributors' changes arrive without having gone through them. He wants those checks to happen whenever code is pushed or proposed.

GitHub Actions is the approach that Delba de Oliveira's July 22, 2026 article on Claude Code verification loops lists for this. A developer defines a job that invokes Claude with a verification skill, which is a written set of checks that Claude applies to the work. The same checks that run locally then fire on every push or PR.

For Jonas the order is to capture his local checks as a skill and then define a GitHub Actions job that invokes Claude with it. Having GitHub Actions set up and configured is also the condition for commenting `@claude` on a finding from Code Review (research preview).